# Decision guide: where does this requirement go in Claude Tag?

Claude Tag (Claude in Slack) starts each channel session in a sandbox with standard tools. When a channel's work calls for something missing from it, work through these questions. An environment, in this guide, is the shared cloud configuration that an Owner creates and chooses for a channel, workspace or organization.

**Is it a secret, such as an API key or token?** Use a connector, which holds the credentials Claude uses to reach a system. Never use an environment variable for this. All sessions on an environment read its variables, and Claude is able to print them. A connector keeps the credential outside the sandbox and adds it to matching requests at the network layer.

**Should only some channels have that credential?** Place the connector in a bundle. It goes wherever the bundle goes, which lets admins decide per channel whose sessions can use it.

**Does it concern one repository, like installing that project's dependencies?** Write it in the repository's `CLAUDE.md`. Claude reads that file on starting work in the repository, and the repository's maintainers keep it up to date.

**Is it a tool that must exist before Claude starts, such as a runtime or database client?** Install it in the environment's Bash setup script.

**Is it a non-secret value for every session?** Add it to the environment variables, one `KEY=value` pair per line. A feature flag or deployment target fits here.

**Is it web access that needs no credential?** Set the environment's network access level.